**Q: Headers for creating a Managed Agents agent with curl on api.anthropic.com?**

Anthropic's example curl call to Create Agent (`POST https://api.anthropic.com/v1/agents`, part of the Claude API's Managed Agents beta) sends four headers:

```bash
-H 'Content-Type: application/json'
-H 'anthropic-version: 2026-10-21'
-H 'anthropic-beta: managed-agents-2026-04-01'
-H "Authorization: Bearer $ANTHROPIC_API_KEY"
```

`Content-Type` declares the JSON body, and `anthropic-version` is set to `2026-10-21`. The `anthropic-beta` value `managed-agents-2026-04-01` is mandatory because the endpoint is in beta. Your API key travels as a bearer token in the `Authorization` header. That last header is wrapped in double quotes so that the shell expands `$ANTHROPIC_API_KEY`; the other three contain no variables and use single quotes.